**`options.MetadataAddress` in a C# MCP server**

`MetadataAddress` is an `AddJwtBearer` option that gives ASP.NET Core the URL where the authorization server publishes its metadata. A Model Context Protocol (MCP) server built with the C# SDK on .NET 10 can set it in place of the `Authority` option. The reason is that `Authority` looks only for OpenID Connect Discovery metadata, while `MetadataAddress` can name a location such as the one below.

```csharp
var metadataUrl = "https://auth.example.com/.well-known/oauth-authorization-server";

builder.Services.AddAuthentication(JwtBearerDefaults.AuthenticationScheme)
.AddJwtBearer(options =>
{
    options.MetadataAddress = metadataUrl;
});
```